**Questions and answers: what Sales Pipeline for GoHighLevel reaches beyond deals**

*Is MakeBox's Sales Pipeline for GoHighLevel plugin limited to deals?*
No. Its listing in the Claude plugin marketplace states: "You get all MakeBox tools for GoHighLevel, not only deals". The listing counts more than 700 actions and names contacts, conversations, calendars, workflows, invoices, emails, social posts and AI agents among the areas covered.

*Which skill handles those other areas?*
Work outside deals falls to `more-gohighlevel-tools`. It reads or changes any part of GoHighLevel other than deals, and it can show everything MakeBox is able to do there. According to its description, it is the skill to use when no other installed skill fits.

*What else does the plugin include?*
Five more skills come with it, making six in total: `find-stuck-deals`, `forecast-sales`, `plan-next-step`, `show-pipeline-board` and `update-deals`. A skill is a part of the plugin built for one kind of task. The plugin also includes a connector named Makebox Ghl.

*Where does the connector connect?*
Makebox Ghl connects to `mcp.makebox.ai`.

*Does each MakeBox plugin for GoHighLevel need its own plan?*
The listing says it does not. In its words, "One MakeBox plan covers all the tools and all MakeBox plugins for GoHighLevel."